**Ending the habit of refreshing a pull request page**

Someone blocked on a teammate's GitHub pull request can have its updates delivered to a Slack thread instead of checking the page repeatedly. The feature for this is a Claude Tag subscription, requested by asking `@Claude` to subscribe to the pull request. Pass or fail results appear in the posts because Claude looks at the workflow runs and their logs. Pull requests that Claude itself opened can be followed the same way, and subscriptions can be listed or cancelled afterward as standing work.